**Q: My students want to use tools from other Claude legal plugins. How do I keep oversight?**

The cross-plugin checks step of `/legal-clinic:build-guide`, in the legal-clinic plugin of anthropics/claude-for-legal, offers to wrap skills from other plugins in supervision. It mentions defined-terms checks, document consistency, section references and research verification. With the wrapper, the student runs the check, the output flags uncertainty for the supervisor's review, and nothing goes out without the supervisor's sign-off.

For each skill you name, Claude records three things: the skill name, when students should use it, and which supervision wrapper applies. The wrapper options are always reviewer, only when flagged, or never without supervisor.